**Q: I assume the Zoom plugin for Claude reads one environment variable for all its MCP servers. Correct?**

No. The README of the Zoom plugin in `anthropics/knowledge-work-plugins` lists three environment variables. Before using the bundled MCP servers, you export bearer tokens for whichever Zoom surfaces you want Claude to use:

```bash
export ZOOM_MCP_ACCESS_TOKEN="your_zoom_user_oauth_access_token"
export ZOOM_DOCS_MCP_ACCESS_TOKEN="your_zoom_docs_mcp_access_token"
export ZOOM_WHITEBOARD_MCP_ACCESS_TOKEN="your_zoom_user_oauth_access_token"
```

The values differ in kind. `ZOOM_MCP_ACCESS_TOKEN` and `ZOOM_WHITEBOARD_MCP_ACCESS_TOKEN` each take a Zoom user OAuth access token, while `ZOOM_DOCS_MCP_ACCESS_TOKEN` takes a Zoom Docs MCP access token. The strings in quotation marks are placeholders that you replace with your own tokens. The servers themselves are defined in the plugin's `.mcp.json` file.